`invalid_scope` has two meanings when signing in with Claude, a Beta Service. From the PAR (pushed authorization request) endpoint or the token endpoint, it says that the app isn't allowed the scope it requested, so enable the scope on the app's **Permissions** tab or stop requesting it. On a refresh, it says that the request included a scope that the person never approved. In that case, omit `scope` or restrict it to approved scopes.